**`AllowMarketplaceSubscription` in the Claude Code IAM policy**

`AllowMarketplaceSubscription` is the Sid of the second statement in the IAM policy for Claude Code on Amazon Bedrock. It allows two AWS Marketplace actions on every resource, and a condition limits them to cases where `aws:CalledViaLast` equals `bedrock.amazonaws.com`. It follows the statement that grants the `bedrock:` actions.

```json
{
  "Sid": "AllowMarketplaceSubscription",
  "Effect": "Allow",
  "Action": [
    "aws-marketplace:ViewSubscriptions",
    "aws-marketplace:Subscribe"
  ],
  "Resource": "*",
  "Condition": {
    "StringEquals": {
      "aws:CalledViaLast": "bedrock.amazonaws.com"
    }
  }
}
```